# Questions and answers on the GEO-to-nf-core workflow

These questions concern `scripts/sra_geo_fetch.py`, the script in the nextflow-development skill of Anthropic's bio-research plugin that prepares public GEO studies for nf-core pipelines.

**What does a full run look like?** The skill's complete example reanalyzes GSE110004, a yeast RNA-seq study, in four steps. It runs `info`, then `download` with `-i` to choose the paired-end RNA-Seq group, then `samplesheet`, and finally `nextflow run nf-core/rnaseq --input samplesheet.csv --outdir results --genome R64-1-1 -profile docker`.

**Can the download run without a menu prompt?** Yes. After reviewing the sample groups with `sra_geo_fetch.py groups`, pass the chosen group to `--subset`. This command takes only paired-end RNA-Seq data:

```bash
python scripts/sra_geo_fetch.py download GSE110004 -o ./fastq \
    --subset "RNA-Seq:PAIRED" --parallel 6
```

**What does the samplesheet step need?** It needs the GEO ID and the folder of downloaded FASTQ files, given with the required `-f/--fastq-dir` option. The output path, `-o/--output`, falls back to samplesheet.csv, and `-p/--pipeline` is auto-detected if omitted. The result is a samplesheet compatible with nf-core pipelines.

```bash
python scripts/sra_geo_fetch.py samplesheet GSE110004 \
    --fastq-dir ./fastq \
    -o samplesheet.csv
```

**Should the suggested nf-core command be run straight away?** The skill's GEO/SRA guide places a decision point first. Confirm that the pipeline is the right one, that the genome reference matches the organism, and whether extra pipeline options are needed. Execution then proceeds through the main SKILL.md workflow, starting at Step 1: Environment Check.